"I just need the standard numbers on stablecoins and lending, and I can't write queries," says a product manager preparing slides for a planning meeting. Her team's analyst is away until next week.

She can skip the query step. The Allium connector for Claude, which brings blockchain data into a Claude conversation, offers two routes: run SQL, a database query language, or pull ready-made metrics. Those metrics cover four areas: stablecoins, DEXes (decentralized exchanges), lending, and RWAs (real-world assets). Since two of the four match her slides and the metrics are already prepared, she has no SQL to write. She adds Allium to Claude from its marketplace page and asks for the stablecoin and lending metrics she wants to show.